Claude can serve as a research assistant for a literature review. The researcher tells Claude the research question, and Claude searches a connected database, such as PubMed, for papers relevant to it. Claude then helps identify which of those papers are the most important to read. The help continues into the reading stage: as the researcher uploads each paper and works through it, Claude organizes the findings. Searching PubMed in this way requires connecting PubMed to Claude first.